**Adding your organization's own plugins**

Plugins & skills, a page in Organization settings for Claude Team and Enterprise plans, lets an Owner add the organization's own plugins for use in claude.ai and Cowork. Three origins are accepted: a GitHub repository, a GitLab repository, or a zip file. The Inventory tab (the Plugins page in the Library group layout) is the place where these plugins are added.